**How does self-hosted Claude Managed Agents decide who owns a resource? I'd like to tidy up our issuer entry's name during the HTTPS move for our upgrade from 0.17.0.**

Leave the name alone. The server records ownership as a pair: the issuer entry's `name` and the caller's subject, meaning the ID that `subject_claim` selects. If the provider, the entry `name`, or the subjects change, callers can be locked out of their own resources or end up taking over someone else's.

Before you change anything, confirm that each caller gets the same subject at the HTTPS address as at the HTTP one. If any subject differs, stop there and follow the documentation in the new release's archive.